**`anthropic-workspace-id` on Claude Platform on AWS**

The `anthropic-workspace-id` header names the workspace in an Update Agent request sent to Claude Platform on AWS. Update Agent is the beta Managed Agents endpoint for editing an agent. A curl call sets the header like this:

```bash
-H "anthropic-workspace-id: $ANTHROPIC_AWS_WORKSPACE_ID"
```

The workspace does not appear in the URL, whose path on AWS is only `/v1/agents/$AGENT_ID`.